**Controlling output format in an Agent Skill**

When an Agent Skill on Claude Platform must produce output in a certain shape, such as a report with set sections, the author can place the layout itself in the Skill's instructions. The wording around that layout may demand an exact match or offer it as a default to adapt, depending on how much strictness the author needs. Supplying an output layout in this way is called the template pattern.